A startup engineer rents a hosted browser that can load pages but cannot yet hover or drag. He wonders whether Claude can use it before every action is built.

It can, through the beta browser toolset (`browser_toolset_20260801`) in the Anthropic Python SDK. His driver subclasses `BetaAbstractBrowserToolset20260801`, forwards its options to the base class, and overrides only the members, meaning individual browser actions, that his backend supports.

```py
from anthropic.tools.browser import (
    BetaAbstractBrowserToolset20260801, BetaBrowserNavigateResult, BetaToolsetCallContext,
)
from anthropic.types.beta import BetaBrowserNavigateInput

class MyBrowser(BetaAbstractBrowserToolset20260801):
    def __init__(self, backend, **options):
        super().__init__(**options)
        self.backend = backend

    def navigate(self, context: BetaToolsetCallContext, input: BetaBrowserNavigateInput) -> BetaBrowserNavigateResult:
        page = self.backend.goto(input.url, input.tab_id)
        return BetaBrowserNavigateResult(url=page.url, status=page.status, title=page.title)
```

A member he leaves alone, such as `hover`, is sent to the API as `enabled: false`. The `input` argument is the parsed `BetaBrowser<Member>Input`, and its docstring is the member's contract. The excerpt omits `_browser_state(context)`, which every driver must implement.